**Questions and Answers on Claude Cowork and the "Claude for Legal teams" Webinar**

**Does the webinar cover law firms, or only corporate legal departments?**
It covers both. Anthropic describes "Claude for Legal teams" as showing how in-house teams and firms are using Claude Cowork. The webinar is offered on demand.

**What kinds of legal work does it show those teams doing with Cowork?**
Three are named: contract review, drafting and day-to-day document work. Anthropic introduces the session with the line "Watch Claude Cowork tackle the legal work that eats up your week."

**What role does Anthropic give Cowork within a legal workflow?**
The webinar page assigns it the first-pass review, meaning the initial review of a document. The stated purpose is to direct the legal team's time to the calls that actually need a lawyer.

**Is deployment discussed, or only the product's use on documents?**
Deployment is one of the listed topics. Anthropic says the session gives practical answers on security, on data privacy, and on the rollout questions that an organization's IT team and GC (general counsel) are going to raise. The webinar's description also says the presenters take questions on what it looks like to actually roll Cowork out.

**Who speaks in the session?**
Three Anthropic staff members are featured: Mark Pike (Legal Counsel), Maggie Russo (Applied AI) and Grace Stewart (GTM, short for go-to-market).